**What should users see when nothing in the list answers?**

*Frontend-minded developer:* We retry refused Claude API requests across two models in our own code. Design wants to know whether there's an "all declined" state to build, or whether Claude supplies something for it.

*Answer:* Build that state. When every model in your list declines, the last refusal stands: the loop ends holding a response whose `stop_reason` is `"refusal"`, and your app shows a message of its own. Test for it after the loop, for example in Python:

```python
if response.stop_reason == "refusal":
    print("Sorry, this request could not be answered.")
```

The same check catches a loop that stopped early on the `reasoning_extraction` category. Another model can usually answer a refused request, but not always, so this path can really run.